To be alerted when a risk is accepted, a control is attested as Failed, an unlisted person edits an attestation, one person makes many changes quickly, or an attestation ends on its own, send Security posture activities from the Compliance API Activity Feed to your security information and event management (SIEM) system and run rules over them there. Anthropic offers a sample rule for each of those five cases, and every one filters on the activity type `org_security_control_attestation_updated`.